**I'm new to this. I listed the versions of a memory in my Managed Agents store, but none of them include the text. Did I lose it?**

Probably not: the list call leaves the text out unless you ask for it. Memory versions are the snapshots that a Claude Managed Agents memory store (public beta) keeps for each change, and listing them returns only metadata by default. Add `view="full"` to have each version's `content` included. In the Python SDK:

```python
for v in client.beta.memory_stores.memory_versions.list(
    store.id, memory_id=mem.id, view="full"
):
    print(v.id, v.content)
```

One exception applies: a version that has been redacted has had its `content` cleared, so the full view has no text to show for it.